**Writing a backup script. If I dump each Claude Tag Bundle object to JSON, have I captured the whole configuration?**

No, that dump would miss the access. In the Claude Tag API (beta, Claude Enterprise organizations only), the Bundle object is `beta_claude_tag_bundle`, found on `beta/organization/claude_tag/bundles`. It carries the Bundle's name, its description, and its instructions. The access that the Bundle grants is not part of that object.

So your script would preserve what the Bundle is called, how it's described, and what instructions it holds, but not what it gives access to. Repository access, for example, is kept in the Bundle's write access list and read-only list, which the Bundle object doesn't include.